Picture a Claude API application that already gives Claude several tools and then adds more from a trusted third-party server via the Anthropic MCP connector API. The developer has no second triggering model to learn, because the new tools are triggered in the same way as the existing ones. That shared behavior applies, once the connection is in place, to the tools of any remote MCP server, meaning a company-deployed server that offers tools over the MCP protocol.